**Q: Ran `/claude-api build-eval` headless and got no clickable options, just a plain question. Is something broken?**

Nothing is broken; that is the fallback. The `claude-api` skill's eval interview normally presents decisions through `AskUserQuestion`, a tool that shows multiple-choice questions, up to four related ones per call, with the recommended option listed first. That tool may not be available in headless runs.

When it is missing, the interview switches to asking one short question at a time. A decision such as which grader type to use then comes as its own brief question, where it could otherwise have been batched with several related ones. The two required sign-offs, on the eval's inputs and on its grading method, take a prose answer in any case and still need a clear yes.